Getting an output as long as 8,192 tokens from Claude Sonnet 3.5 has needed no beta header since August 19, 2024, the day that capability came out of beta in the Claude API. During the beta period, which began on July 15, 2024, a request opted in to the longer outputs with this header:

```
anthropic-beta: max-tokens-3-5-sonnet-2024-07-15
```